**Embedding space: where Voyage AI search happens**

Embedding space is the vector space in which Voyage AI embeddings, numerical representations of text, are compared. Semantic search uses it in a fixed pattern. Each document becomes a vector, the query becomes a vector, and a nearest neighbor search picks the document at the smallest distance from the query as the most relevant one. In the quickstart of Claude Platform's embeddings guide, a single model, `voyage-4`, produces the vectors for the documents and for the query alike.